**The `matcher` field in Claude Code hooks**

A `matcher` is the filter that narrows when a Claude Code hook runs. Hooks are user-defined shell commands that Claude Code executes at specific points in its lifecycle, called events. Leave the matcher out and the hook fires on every occurrence of its event. Add one and the hook runs only for the occurrences that match. On a `PostToolUse` hook, for example, a matcher can restrict a code formatter to file edits so that it does not run after every tool call.